Lukas set up Claude Code long ago to run a formatting script automatically, and a colleague recently added a file telling Claude how to run the tests. Before letting Claude tend a pull request unattended, he wants to know whether either of them can execute something he hasn't seen. Both can during a watch, the ongoing work that `/ship` or `/steward` starts.

His automatic script is a Claude Code hook. During a watch, his hooks run without asking, and they may run a file that Claude has edited.

The colleague's file is `.claude/skills/steward/SKILL.md`, which holds a repository's instructions for watches. Claude follows it if his checkout has one, and anyone who can merge to the repository can write that file. Code from either source can run on his computer with his credentials.